The front-end developer on an online tutoring marketplace has been asked to give schools a way to start paying for Claude usage from their own accounts. He has begun sketching a custom control and is unsure what it should look like or where it belongs.

Linked billing, in beta on the Claude API, starts approval from a "Link your Claude organization" button. Anthropic provides the button's HTML, colors, and logo ready to copy, so he doesn't need to design them.

The button goes where customers manage billing or integrations. For the tutoring marketplace, that means the school's billing settings or its integrations screen. A click goes to the marketplace's back end, which sends a pushed authorization request to `auth.claude.com` and then redirects the browser to the page where the school approves the app.